Nobody on the risk detection mailing list of a self-hosted Claude Managed Agents server is hidden from the rest. If an on-call address and a team lead's address both get the alerts, each of them sees the other, and both get all of the emails. The list that behaves this way is `recipients` in the server's `mail` settings.